**The first minutes of the ai-governance-legal cold-start interview, in order**

The `ai-governance-legal` plugin in Anthropic's `claude-for-legal` GitHub repository is set up through its `cold-start-interview` skill, which questions the user and writes a practice profile, the configuration file that the plugin's other skills read. The scripted interview begins in this sequence.

**First, the scope.** The opening lists what the plugin will help with: AI impact assessments, vendor AI reviews, use case triage, and watching for regulatory change. Before doing any of that, it says, "I need to know what kind of AI governance shop this is. Ten to fifteen minutes."

**Second, notice of a document request.** The user hears that they will be asked to show their AI or acceptable use policy, a prior impact assessment if one exists, and their key vendor AI agreements. The stated reason is, "I'll learn more from those than from anything you tell me."

**Third, Part 0.** Titled "Who's using this, and what's connected," this part precedes the AI governance specifics. According to the skill, its questions shape how the plugin works, not what it can do.

**Fourth, the role question.** The user says who will use the plugin day to day: a lawyer or legal professional, a non-lawyer with attorney access, or a non-lawyer without regular attorney access.

**Fifth, the practice setting.** This question is asked once and early. The choices are solo or small firm with no hierarchy, midsize or large firm, in-house, government/legal aid/clinic, or none of these. The answer feeds the governance team and escalation matrix, which every skill in the plugin checks before telling the user to loop in someone above them.